**Q: My machine has a gcloud login, and my code also passes a credentials object to `AnthropicGoogleCloud`. Which one actually gets used?**

The object you pass. `AnthropicGoogleCloud`, the Anthropic Python SDK client for Claude Models on Google Cloud (Anthropic managed), checks three sources in a fixed order and the first match wins:

1. `token_provider`, a callable that returns a GCP access token.
2. `credentials`, a `google.auth` Credentials object, which is refreshed as needed.
3. Application Default Credentials (ADC), the credentials discovered through `google.auth.default()`. Your `gcloud auth application-default login` session falls here.

Since `credentials` ranks above ADC, your gcloud login serves only when neither argument is given. The exception is `skip_auth=True`, which skips token attachment so that this order doesn't apply. It is mutually exclusive with the credential arguments.